**When to delete a new grant credential and start again**

Deleting a credential that was just created, then adding it a second time, is the prescribed fix in one situation: the request included a scope or a tenant, and the response shows that value as `null` or omits it. The agent's developer looks for this right after the creation call. It is the last of the steps that give an agent access through a `wag` vault credential, part of the workload authorization grants beta in self-hosted Claude Managed Agents.